**Who Does What: Roles in Study Closure and Confidentiality**

This role reference draws on Sections 10.1.2 (Study Discontinuation and Closure) and 10.1.3 (Confidentiality and Privacy) of FDA-Clinical-Protocol-Template.md, part of the clinical-trial-protocol skill in Anthropic's anthropics/healthcare repository.

**Principal Investigator (PI).** When a study is prematurely terminated or temporarily suspended, the PI promptly informs study participants, the Institutional Review Board (IRB) and the sponsor, and gives the reason(s). Handling of enrolled participants after premature termination is covered in Section 7, Study Intervention Discontinuation and Participant Discontinuation/Withdrawal.

**Protocol author.** The author describes who would have access to records. The template's list includes the investigator and other study staff, the clinical monitor, funding institutions, representatives of the National Institutes of Health (NIH) Institute or Center (IC), the IND/IDE (Investigational New Drug or Investigational Device Exemption) sponsor, IRB representatives, regulatory agencies, and representatives of the pharmaceutical company supplying the product tested. The author should also consider whether outside monitors or auditors will need access.

**Sponsor.** In the example confidentiality text, which requires customization, the sponsor's prior written approval is needed before study information or data is released to any unauthorized third party. That confidentiality covers biological sample testing and genetic tests along with clinical information.

**Inspecting parties.** The same example text lets the study monitor, other authorized sponsor representatives, and representatives of the IRB, regulatory agencies or the pharmaceutical company supplying study product inspect the investigator's required records, including medical and pharmacy records.

**NIH and the Secretary of Health and Human Services.** Authorization for a Certificate of Confidentiality comes from NIH through section 301(d) of the Public Health Service Act (42 U.S.C. 241(d)), which gives the Secretary authority to protect the privacy of study participants. The NIH Certificate of Confidentiality Kiosk has more details.